Marcus sends a chat notification to his data team whenever the agent's background cleanup job is over. His current trick is to wait ten minutes with no activity and assume it finished.

The beta Claude Managed Agents API gives a definite signal. A workflow run, which is background work that the session's agent starts, emits `workflow_run.status_ended` exactly once, as the last of its `workflow_run.*` events. Marcus can request these from `GET /v1/sessions/{session_id}/events` with `types[]=workflow_run.status_ended`, then word his message by `result.type`:

- `completed`: the run's plan, a program the agent wrote, finished. This does not say whether the work succeeded.
- `error`: the run failed or reached its time limit, and `result.error` gives the reason.
- `stopped`: the agent stopped the run.

The `workflow_run_id` on the event identifies which run ended.